# Test fixtures for a Security posture comparison job

If you build the daily check that compares attestation activities in your SIEM (security information and event management) store with the current results of the Compliance API's Security posture endpoint, these four cases make useful fixtures. Run 1 is the first run for the organization. Row numbers refer to the check's decision table, which gives each control a verdict of Match, Expected, or Look into.

| Run | Control | Stored | Response entry | Assert |
| --- | --- | --- | --- | --- |
| 1 | `directory_sync_enabled` | `attested`, `accepted_risk`, created at `2026-10-20T15:04:00.220114Z` | `failed_check_accepted_risk`, `in_force`, same `attested_at` | Row 1, Match |
| 1 | `allowed_invite_domains` | Nothing | `descriptive`, `attestation` `null` | Set aside by rule S4 |
| 1 | `oauth_conditional_access` | Nothing | `attestation` with `state` `review_due` | Row 10, Look into; placeholder stored at once, no review |
| 2 | `oauth_conditional_access` | The placeholder from run 1 | Unchanged | Row 5, Expected; act once on `review_due` |

The first fixture tests status pairing, since `failed_check_accepted_risk` in the response pairs with `accepted_risk` in the activity. The second confirms that a `descriptive` entry is skipped before any row is chosen.

The last two fixtures must run in order, because they test how a placeholder feeds back into the comparison. A placeholder stands in for what one source lacks. For row 10, you build it from the response entry and mark it as having no activity. The decision table then reads it as an `attested` activity at that `attested_at`, whose value pairs with its `status`, if any. That reading is why run 2 lands on row 5 rather than row 10 again. Add one more assertion: every run that shows the attestation updates the placeholder's `status` and `state`.